**Upgrading from Claude Fable 5.1 to 5.2 on Amazon Bedrock. Resumption should just carry over, yes?**

It isn't listed there. For the Resumable Messages beta, which lets a long Claude turn pause and resume with a token, the newest Fable model on the Amazon Bedrock list is Claude Fable 5.1. Claude Fable 5.2 appears on two other AWS options. One is Claude Platform on AWS. The other is Amazon Bedrock (bedrock-runtime), where the beta works through InvokeModel only, not Converse, and isn't available in AWS GovCloud. To resume turns on Fable 5.2, move to one of those two. Fable 5.1 remains supported on Amazon Bedrock outside GovCloud.